Knowing who assumed a role is different from having a log of which objects were read, written or deleted. An organization that connects an Amazon S3 bucket to Enterprise Frontier Safeguards (beta, Claude Platform) answers the first question by reviewing `AssumeRole` calls in the `us-east-2` **Event history** of AWS CloudTrail. If it also wants the second record, it sets up logging of object reads, writes and deletes as its own step.